Anthropic's tool runner, a beta feature of the Claude SDKs, maintains its own message history when your code leaves it untouched. Each time Claude's response includes tool calls, the runner appends that assistant message along with any tool results and moves on to the next request. A response with no tool calls ends the loop. You therefore don't need to store or resend earlier turns yourself unless you choose to modify the runner's messages.